The Cowork preview pane became reachable by keyboard in Claude Desktop v1.19367.0 (2026-07-07). Tab reaches a control labeled "Preview page". Enter then moves focus into the loaded page. To move focus back out of the page, press `F6`, or use `Ctrl+F6` as the alternative.